A `tool_use` block in an Inference hooks tool call frame describes one call Claude wants to make, for a Claude Enterprise organization's AI security server to judge. For a tool on an MCP server it looks like this:

```json
{
  "type": "tool_use",
  "id": "toolu_01GhIjKlMnOpQrStUvWxYzAb",
  "tool_name": "crm_search",
  "input": {
    "query": "accounts renewing in Q4"
  },
  "tool_info": {
    "type": "third_party",
    "toolset_name": "crm",
    "origin": "https://mcp.crm.example.com",
    "verified_origin": true
  }
}
```

The tool's name is in `tool_name`, its arguments are in `input`, and `tool_info` identifies who provides it.